Marta leads a payments squad and started using Claude Code a month before her teammates. She now spends her evenings drafting a training curriculum and a rollout tracker, and she worries that interest will collapse when she goes on leave.

Anthropic's Claude Code champion kit, a guide for engineers who help colleagues adopt Claude Code, points her elsewhere. One of its three champion behaviors is "growing the circle", and the aim there is neither to build a program nor to own a rollout. Marta should set up a small number of lightweight habits, such as a dedicated channel or a weekly thread, which keep momentum going after she stops pushing. The kit also gives her a finish line: once people other than Marta are answering the questions in the channel, the champion role has done its job.